Bus arrival times sit behind a function in a transit app's own Rust server. The agent asks for them, yet no answer ever comes back, because the developer assumed the platform would execute the function. In Claude Managed Agents (beta), a custom tool is run by the developer's client.

The request appears on the session stream as an `AgentCustomToolUse` event. When its `evaluated_permission` is `Allow`, the Rust client executes the tool using `call.name` and `call.input`, a `serde_json::Value` (`cargo add serde_json`), and returns the output `String` under the call's ID. `run_custom_tool` is the developer's code:

```rust
// Event = BetaManagedAgentsStreamSessionEvents
// Permission = BetaManagedAgentsAgentEvaluatedPermission
Event::AgentCustomToolUse(call) if call.evaluated_permission == Some(Permission::Allow) => {
    let output: String = run_custom_tool(&call.name, &call.input);
    let event = BetaManagedAgentsEventParams::user_custom_tool_result(&call.id, output);
    events.send(EventSendParams::builder().session_id(&session.id).events([event]).build()).await?;
}
```

Other permission values need their own handling, and a call that already has a result must be skipped.